**Making CI fail on minor problems in a Claude Code plugin manifest**

Some flaws in a Claude Code plugin's `plugin.json` don't prevent loading. The author may have left out `author`, `description` or `version`, chosen a `name` that is not in kebab-case, or included a top-level field that Claude Code doesn't recognize and strips. For these, `claude plugin validate` reports `Validation passed with warnings`. A team that wants its CI run to fail on such warnings passes `--strict` to the command.